For the Claude Tag console's gateway connection check to pass, the gateway needs to return a 2xx status to one particular identity token while giving its subject no access at all. That token is issued for a reserved test agent in the organization. An engineer setting up the gateway for Federated agent access can read the test agent's subject in the **Connect a gateway** dialog, where it is labeled **Control subject**.